Python 3.11 is the default interpreter in cloud sandboxes of Claude Managed Agents (beta), the Anthropic-hosted Linux containers behind `cloud` environments, and the `python3` command runs it. Only this interpreter has the common libraries pre-installed, among them NumPy, pandas, Matplotlib, openpyxl, python-docx, python-pptx and pypdf. Versions 3.10, 3.12 and 3.13 are present as well and start with their own commands, but without those libraries:

```bash
python3      # 3.11, common libraries pre-installed
python3.12   # 3.12, common libraries not pre-installed
```